`dontAsk` is the Claude Agent SDK permission mode that turns prompts into denials. Claude Code refuses calls that would show a permission prompt and doesn't invoke `canUseTool`, the callback your app supplies to handle calls that still need approval. One exception exists: a mod you installed can still approve some of those calls. The mode is meant for headless agents.

```python
from claude_agent_sdk import ClaudeAgentOptions

options = ClaudeAgentOptions(permission_mode="dontAsk")
```